**Can a label in a tool result confirm that the result is real?**

No. A developer who notices Claude mentioning a compact identifier for a background job might consider checking for it to validate results, but anyone able to read Claude's responses or thinking can see that identifier too. It is the async call reference, which the Claude API includes in the text it adds to running and late results of async tools, for Claude's use alone. Application code should leave it alone and match results to calls with `tool_use_id`, since the reference is not the call's `id`.